# True or false? Six claims about self-hosted sandboxes in Claude Managed Agents

A self-hosted sandbox is an environment of type `self_hosted`, in which a worker process that you operate carries out an agent's tool calls. Judge each claim before reading its answer.

**1. "The feature is generally available."**
False. It is in beta, with the header `managed-agents-2026-04-01`, on the Claude API, Claude Platform on AWS, and Claude Models on Google Cloud (Anthropic managed).

**2. "On Google Cloud, the worker is something I build."**
True. On Claude Models on Google Cloud (Anthropic managed), you write your own worker, and it calls the Environments Work endpoints.

**3. "Anthropic never receives the results of my tool calls."**
False. Execution, files and network egress sit in infrastructure you control, but the agent still runs at Anthropic. Tool inputs and outputs are sent to Managed Agents so that the model can see what happened and pick its next action.

**4. "Self-hosted sandboxes and self-hosted Claude Managed Agents are the same thing."**
False. The first relocates only the sandboxes. The second puts the whole Managed Agents service on your infrastructure.

**5. "Running the sandbox myself makes sessions eligible for zero data retention (ZDR)."**
False. The feature isn't ZDR-eligible, with an exception only for self-hosted Managed Agents under Legacy ZDR. Sessions hold state, and a transcript persists until you delete it.

**6. "To move from `claude-sonnet-5` to `claude-opus-5`, I edit the environment."**
False. The agent carries the model setting, and the environment doesn't. Both models work, since self-hosted sandboxes support every Claude model that Managed Agents offers.